**A one-question test for programmatic tool calling**

*I've built several Claude agents. How do I judge whether programmatic tool calling suits a given step?*

Ask whether you could write a rule for the tool results before seeing them. In programmatic tool calling, Claude writes code that calls your tools and reads only the code's final result, and that code is written before any tool runs.

If a rule exists up front, the feature fits. "Keep the 3 services that fail most" is such a rule. If no rule exists, the fit is weaker, since Claude must read each result to decide what to do next. Log investigation is an example of the weaker case: each log tells Claude which log to search next.